The Chat and Cowork switch on a project's page under Unified Claude was removed in Claude Desktop v4.16336.0 (2026-11-03), in third-party (3P) deployments. Without the switch, a message sent from that page starts a Cowork task. On a computer that can't run Cowork, the message starts a chat instead.